An AWS organization policy exception can leave out Anthropic's IAM roles whose names start with `anthropic-review-broker-` without the setup check revealing it. This applies to customer-owned Amazon S3 storage for Enterprise Frontier Safeguards (EFS, in beta). A passing result isn't evidence that those callers are allowed, since the `review` role is never exercised by **Test setup** in the Claude Console.